`ToolPermissionContext`, the context available to a `can_use_tool` permission callback in the Claude Agent SDK for Python, received five new fields in version 0.1.74: `decision_reason`, `blocked_path`, `title`, `display_name` and `description`. They were added so that callbacks could present richer permission prompts.

```python
def print_prompt(context: ToolPermissionContext) -> None:
    print(context.title)
    print(context.description)
    print(context.decision_reason)
```